On Monday morning Hiroshi, a data analyst at a furniture retailer, tries his team's Claude Code plugin to pull inventory numbers. The remote server rejects the request with status 401.

The MCP authentication reference in Anthropic's plugin-dev toolkit (repository anthropics/claude-plugins-official) covers this error under common issues for Model Context Protocol servers. For 401 Unauthorized it gives four checks: that the token is set correctly, that it hasn't expired, that it has the required permissions, and that the header format is correct.

Hiroshi can work through them in order. Running `echo $API_TOKEN` shows whether the variable holds a value. Next he confirms that the token is still current and carries the permissions the service needs. For the format check, the header must read like `"Authorization": "Bearer sk-abc123"`, with the `Bearer ` prefix in front of the token.